**`type: Type::TEXT` in a PHP `with()` call**

`type: Type::TEXT` is an argument to delete when you move the Claude PHP SDK to the version for API version `2026-10-21`. `with()` on classes such as the beta Managed Agents `ManagedAgentsTextBlock` no longer has a `type` parameter.

```php
// Before
ManagedAgentsTextBlock::with(text: 'Hello Claude!', type: Type::TEXT);

// After
ManagedAgentsTextBlock::with(text: 'Hello Claude!');
```

If the named argument stays, PHP throws "Unknown named parameter". In a positional call, each argument that came after `type` moves up one place.